**Our numbers live in a couple of ERPs plus a bunch of other tools. Does BlackLine do anything about scattered data like that?**

According to its Claude Marketplace listing, yes: unifying financial data is the first capability BlackLine lists. The platform is described as connecting financial information across ERPs (enterprise resource planning systems), applications and systems. The stated aim is to establish a consistent foundation for AI-powered financial operations. BlackLine is an agentic finance and accounting platform powered by Verity AI and Claude, and connecting data is also one of the three things it says it helps finance and accounting teams do.